# Worked example: syncing state across Zoom breakout rooms

The breakout room guide in the partner-built Zoom plugin for Claude (anthropics/knowledge-work-plugins) recommends that a Zoom App sync state across rooms through its own backend. The design rests on two Zoom Apps SDK values. `meetingUUID` is different for every room and changes on a move to a breakout room. `parentUUID` is the original meeting's UUID, which ties every breakout room to the main meeting.

On room entry, the frontend registers with a POST request:

```javascript
async function registerRoom() {
  const { meetingUUID } = await zoomSdk.getMeetingUUID();
  const context = await zoomSdk.getMeetingContext();

  await fetch('/api/room/register', {
    method: 'POST',
    headers: { 'Content-Type': 'application/json' },
    body: JSON.stringify({
      roomUUID: meetingUUID,
      parentUUID: context.parentUUID || meetingUUID,
    })
  });
}
```

Consider two users. For the one in the main room, `context.parentUUID` is null, so the fallback sends the same UUID as both `roomUUID` and `parentUUID`. For the one in a breakout room, `context.parentUUID` is set, so `roomUUID` names the breakout room and `parentUUID` names the original meeting.

The backend then combines the rooms:

```javascript
app.get('/api/meeting/:parentUUID/state', async (req, res) => {
  const rooms = await db.find({ parentUUID: req.params.parentUUID });
  const aggregated = rooms.reduce((acc, room) => {
    return { ...acc, ...room.state };
  }, {});
  res.json(aggregated);
});
```

This GET endpoint is keyed on the parent meeting. It looks up every room stored with that `parentUUID`, uses `reduce` and object spread to fold their `state` objects into one, and returns the result as JSON.